`deleteCallRecording`, `UpdateAutoDeleteField` and `UpdateRecordingStatus` are the Zoom Phone API operations that act on one call recording, addressed by its `recordingId`. They use three different HTTP methods: DELETE removes the recording, PATCH on the same path updates its auto delete field, and PUT on the `/status` subpath updates its status. The Phone inventory in the partner-built Zoom plugin (anthropics/knowledge-work-plugins) lists them this way:

```
DELETE /phone/recordings/{recordingId}          deleteCallRecording
PATCH  /phone/recordings/{recordingId}          UpdateAutoDeleteField
PUT    /phone/recordings/{recordingId}/status   UpdateRecordingStatus
```